**Q: We have several linked Claude Enterprise organizations. Can a single key push Claude Code managed settings to all of them?**

It can't. Both scopes of the Claude Code Managed Settings API, which is in beta, act only on the organization where you create the Enterprise Admin API key.

Inside that organization, `write:claude_code_managed_settings` switches between applying settings organization-wide or by group and changes the group order. It also creates, replaces, and deletes each group's settings, and sets, replaces, and clears the default settings. `read:claude_code_managed_settings` shows the current state: whether settings apply organization-wide or by group, the group order, every group's settings, and the defaults that apply to everyone else.